Scripts that consume Claude Code's output as a stream may want the partial streaming events as well. Getting them means running in print mode with `--print` or `-p`, choosing `stream-json` through `--output-format`, and adding the CLI flag `--include-partial-messages`. The first two are requirements of the flag, so all three appear together:

```bash
claude -p --output-format stream-json --verbose --include-partial-messages "query"
```